**Is a task budget a strict cap on output tokens?**

No on both points. A task budget is advisory, and it covers more than output: it spans a full agentic loop, meaning thinking, tool calls, tool results, and output together.

Task budgets launched in beta on Claude Opus 4.7 on April 16, 2026, and requests had to include the `task-budgets-2026-03-13` beta header. Given a budget, Claude Opus 4.7 sees a running countdown. It uses the countdown to prioritize work and to finish gracefully as the budget is consumed. Read the number as guidance that the model plans around. Task budgets gained support for Claude Opus 4.8 on May 28, 2026.